**An analyst supervises our Claude Sonnet 5.5 agent and wants to know its plan before it touches anything, plus a wrap-up. Do I need code for that?**

The system prompt can handle it. Claude Sonnet 5.5 follows instructions to give updates at set points, so ask for a line on what it is about to do before its first tool call and a short recap at the end. Such updates help most in human-in-the-loop work like yours, where a person oversees the agent.

Before adding that request, read through the existing prompt for instructions that suppress updates, such as "hold all findings for the final response." Wording like that holds back the model's progress updates and should be removed.